A developer at a small fintech startup has just joined the on-call rotation and opens the team's record of paging decisions for the first time. He wants to know how to read one entry.

His team uses Anthropic's On-Call Kit (anthropics/oncall-kit), whose `templates/paging-log.md` fixes the layout of the entries Claude appends. Every entry opens with a heading:

```
## {{ts}} · {{signal}} · DECISION: {{page @handle / no-page → morning log}}
```

The heading carries the timestamp, the signal and the DECISION. That decision takes one of two forms: "page @handle", naming who was paged, or "no-page → morning log". Below the heading come five fields, in this order: Values, Clause, Ambiguity, Ladder and Links. Scanning only the headings tells him when each decision was made, on which signal, and whether someone was paged; the five fields hold the details.